# Questions about the flags of `claude plugin marketplace add`

Claude Code's shell command `claude plugin marketplace add <source> [options]` registers a marketplace to install plugins from. This page covers four of its flags, and some of them don't combine.

**Where does the marketplace get declared if I pass no flags?**
In the `user` settings file, the default for `--scope`. The other values are `project` and `local`. Running `claude plugin marketplace add your-org/your-marketplace --scope project` shares the marketplace with the project and reports `Successfully added marketplace: your-marketplace (declared in project settings)`, taking the name from the marketplace's manifest. A terminal drops the word `Successfully`.

**Can I avoid checking out a whole monorepo?**
Yes, if the source type is `github` or `git`. Pass `--sparse` followed by the directories you want, and the checkout is limited to them. Other source types don't support it.

**How does a script read the outcome?**
Add `--json`, available from Claude Code v2.1.287. The final line of stdout is then a single JSON object that gives success or failure and the message.

**What does `--claudeai` change?**
From v2.1.273, it makes the argument the name of a marketplace hosted on claude.ai, as printed under `From claude.ai:` in `claude plugin marketplace list`:

```bash
claude plugin marketplace add --claudeai claudeai-organization-library
```

**Which flags work alongside `--claudeai`?**
None of the other three does anything useful. The command refuses `--scope` and `--sparse`, and `--json` has no effect.

**Can my team get a claude.ai-hosted marketplace through our repository's settings?**
No. It is hosted for your account and isn't declared in any settings file, which rules out sharing it through a project's `.claude/settings.json`.